**I assumed I'd only get a receipt when I buy Claude API credits by hand. Auto-reload topped us up last night, so is there any paperwork for that one?**

Yes, there is. With prepaid billing for the Claude API, your organization receives a credit purchase receipt for each usage credit purchase, and that includes purchases made automatically by auto-reload. It makes no difference whether a person started the purchase or auto-reload did. If you bought credits manually once this month and auto-reload made two more purchases, you should have three receipts. This per-purchase pattern belongs to prepaid billing, whereas organizations on a paid usage contract receive a usage invoice at the end of each calendar month.